Before a feature becomes part of the standard Claude API, developers can try it by naming it in their requests. Thinking titles show the pattern: these streamed status lines about Claude's ongoing reasoning are in beta on the Messages API, so a request that asks for `display: "titles"` must also send `thinking-display-titles-2026-12-01` or it gets a 400 error. Values of this kind, which give early access to experimental features and new model capabilities, are called beta headers.